A contained problem turns into a recall when someone shrinks the suspect scope so that the number looks better. A wide scope can be defended if it comes with an honest explanation, but a narrow scope resting on traceability that nobody has cannot be. That reasoning belongs to the reference for the `ncr-writeup` skill in Anthropic's Claude for Manufacturing plugin, which tells Claude never to narrow the scope for the sake of appearance.